The same root cause can produce two different symptoms depending on the platform. On Claude Platform on AWS, a scheduled deployment in Claude Managed Agents (beta) keeps triggering and logs `session_creation_rejected_error` each time, until the developer updates the agent and points the deployment at its latest version. Elsewhere, a single `unknown_error` run is written and the deployment pauses. The cause in both cases is a retired model, which may belong to the deployed agent version, the advisor, or a listed agent.